`usage.output_tokens_details.thinking_tokens` is a field in Anthropic's Messages API responses. It reports how many of the output tokens billed for a response were thinking tokens. The field path is:

```
usage.output_tokens_details.thinking_tokens
```

Streaming changes when the number shows up. In a streamed response, the thinking-token breakdown arrives only on the final `message_delta` event, so the earlier events of the stream do not carry it.